**My plan for animating a Zoom Layers API layout is to call drawImage as often as possible so it looks fluid. Good idea?**

No, the recommendation runs the other way. The Immersive Experiences guide in the Zoom plugin, a partner-built Claude plugin in Anthropic's knowledge-work-plugins repository, advises minimizing drawImage calls during animations in custom meeting layouts built with the Layers API. For smooth transitions, it says to use requestAnimationFrame. It also advises pre-rendering backgrounds to a single canvas image. A game show layout with animated overlays, for example, would prepare its background as one image in advance and keep drawImage calls to a minimum while the overlays move.